**Choosing a minimum version for a hosted agent project**

A developer at a market research agency is writing Go code for several cooperating agents that fetch web pages. He needs to know which dependency version has the settings he plans to use, and his handler logs some session failures as "unknown."

For Claude Managed Agents, the Anthropic Go SDK added these in stages:

- 1.79.0 (2026-10-07): `url_sources` in the `web_fetch` tool config.
- 1.80.0 (2026-10-09): workflows, multiagent configuration and thread status filtering.
- 1.81.0 (2026-10-14): `execution_identity` on agents.
- 2.5.0 (2026-11-02): the session error types `tool_use_limit_reached_error` and `compaction_limit_reached_error`.

Version 1.81.0 covers the configuration items. To handle the two limit errors as known session error types, he needs 2.5.0 or later, which means crossing 2.0.0 (2026-10-21), where support for API version 2026-10-21 was a breaking change.